Two strings describe the web search tool in a Claude API request: the type `web_search_20250305` and the name `web_search`. The text editor likewise has the type `text_editor_20250728` and the name `str_replace_based_edit_tool`. To shield web search from clearing in a request that defines both tools, the name is the string to use: `"exclude_tools": ["web_search"]`. That option goes in a `clear_tool_uses_20250919` edit, the tool result clearing strategy of the context editing beta, which requires the `context-management-2025-06-27` header.